When Claude for Intune, Anthropic's managed iPhone and iPad app for Enterprise organizations, repeatedly signs someone out just after sign-in, start with that person: confirm a Microsoft Intune license, membership in a user group the policy is assigned to, and no excluded group or assignment filter removing them. Then inspect the iOS/iPadOS policy for the custom app `com.anthropic.claudeforintune` and coverage of all device types. Allow about 30 minutes after the latest change. These checks address the most frequent cause, which is that no Intune app-protection policy applies to the employee.